**Why `--chrome`, `/chrome` or the browser tools may be unavailable**

If `--chrome`, `/chrome` and the browser tools are all unavailable in Claude Code, an organization admin's choice can be the reason. Starting with version 2.1.260, dated September 3, 2026, all three went away whenever the admin had switched the feature off for the organization. The control involved was the Claude in Chrome admin setting.